**Agent identity in self-hosted Claude Managed Agents: OAuth tokens**

Agent identity in self-hosted Claude Managed Agents gained workload authorization grants, in beta, on December 9, 2026, a day after the Claude API version launched. With them, your server can get an OAuth access token for each agent in place of a token that you supply. Agents can then call MCP servers that an authorization server protects.